It is late, and Dmitri, on call for a bike rental startup, hears that the reservation agent gave a rider an odd answer. The agent runs on Claude Managed Agents. He has a terminal, a session ID and a thread ID, and no wish to write a program.

One curl command against the beta List Session Thread Events endpoint of the Claude API shows the thread's events:

```bash
curl https://api.anthropic.com/v1/sessions/$SESSION_ID/threads/$THREAD_ID/events \
    -H 'anthropic-version: 2026-10-21' \
    -H 'anthropic-beta: managed-agents-2026-04-01' \
    -H "Authorization: Bearer $ANTHROPIC_API_KEY"
```

Dmitri sets `SESSION_ID` and `THREAD_ID` to the session and thread in question and `ANTHROPIC_API_KEY` to his key, which travels as a bearer token in the `Authorization` header. The JSON reply lists the events under `data`, ordered by `processed_at`.